Seasonal staff come and go at a theme-park operator, and an HR integration moves them between groups in the company's Claude Enterprise (claude.ai) organization. During code review, someone asks whether this header on the group calls is still needed:

```
anthropic-beta: ce-user-management-2026-07-13
```

It is not. On August 19, 2026, the Admin API user-management endpoints for Claude Enterprise organizations left beta. They covered members, invites, groups, and custom roles. The header was no longer required on group and custom-role requests, and requests that still sent it were accepted unchanged, so the team can remove it whenever convenient.

The integration should keep its direct HTTP calls. When the Admin API reached the `ant` CLI and the SDKs on August 26, 2026, the Claude Enterprise user-management endpoints remained curl-only.